**Q: If I lock a cloud environment down with `limited` networking, does that qualify it for zero data retention?**

No. Networking mode controls which hosts the sandbox can reach, and it has no bearing on eligibility for zero data retention (ZDR). Cloud sandboxes in Claude Managed Agents, a beta feature, are not ZDR eligible. An environment built from this config is still a cloud environment and still outside ZDR:

```python
config={
    "type": "cloud",
    "networking": {"type": "limited", "allow_package_managers": True},
}
```

The one ZDR exception is for self-hosted Managed Agents under Legacy ZDR, where self-hosted means the sandboxes run on your own infrastructure. A workload that requires ZDR therefore can't be met by `type: cloud` sandboxes. Sessions are stateful resources, and their transcripts persist until you delete them.